**Routines in Claude Tag for scheduled charts**

A routine in Claude Tag is work that runs on a schedule. With a data warehouse connection, a routine can have Claude Tag execute a query and post the resulting chart at a recurring time. One schedule is every morning, for key metrics. Another fits a number that the team looks at each week, which Claude Tag can post as a routine.